> Our error classifier files `retries_exhausted` under "transient, server already tried several times." Fair?

That label covers only part of it. When a Claude Managed Agents (beta) session goes idle with the stop reason `retries_exhausted`, the agent's turn failed on an error, and there are two ways to get there. Either the retries for the error ran out, or the error was one that can't be retried in the first place. A billing failure belongs to the second group, so the name doesn't imply that the problem is temporary.

Avoid classifying the session's workflow runs (agent-written programs that the server executes in the background) from this stop reason too. It describes the agent's turn, and a run might still be running when the idle arrives. The run's own `workflow_run.status_ended` tells you when it ended.